The tres-report-create skill in the TRES Finance plugin for Claude Code normally picks a report's trigger query from its `entitiesType`, a field returned by `availableReportTypes`. When that value is new or unclear, the skill falls back on defaults. Transaction, ledger and cost-basis reports go to `transaction`. Balances and assets go to `organizationBalance`. Accounts and metadata go to `internalAccount`.